**Aren't "Anthropic managed" and "Google managed" Claude on Google Cloud onboarded the same way? Both use my Google credentials and land on one bill.**

They do share Google Cloud credentials, and charges for both appear on your Google Cloud bill, but the getting-started paths open differently. Claude Models on Google Cloud (Anthropic managed), where Anthropic operates the Claude API, starts with setting up your account. Claude Models on Google Cloud (Google managed), where Google operates Claude within Agent Platform, starts with installing an SDK. After that opening step, each path takes you to your first request.

The setups differ underneath as well. The Anthropic managed offering involves a new Anthropic organization for your project, while the Google managed offering has none and needs the Agent Platform API (`aiplatform.googleapis.com`) enabled.